**Q: Could I point two toolsets at the same MCP server, one per group of tools, in a Claude Messages API request?**

That breaks a rule of the MCP connector, the beta feature for reaching remote Model Context Protocol servers. Every server in `mcp_servers` has a required `name`, a unique identifier, and exactly one MCP toolset in the `tools` array must reference it. Two toolsets for one name is too many, and zero is too few.

The link is made through `mcp_server_name`. A server defined with `"name": "example-mcp"` gets this partner:

```json
{"type": "mcp_toolset", "mcp_server_name": "example-mcp"}
```

Put all of that server's tool settings inside its single toolset.